`token_provider` lets the Python `AnthropicGoogleCloud` client get its GCP access token from a callable. It suits setups that already have a token-minting layer, such as a sidecar, proxy or broker, and don't want the Anthropic SDK to talk to `google.auth` at all. The callable is invoked on every request, so it can refresh internally. On `AsyncAnthropicGoogleCloud` it may be async or return an awaitable, and sync providers are run off the event loop. Here `my_token_broker` stands for your own broker:

```python
from anthropic import AnthropicGoogleCloud

client = AnthropicGoogleCloud(
    project="your-gcp-project",
    location="us-central1",
    workspace_id="wrkspc_...",
    token_provider=lambda: my_token_broker.fetch(),
)
```